Each live event passes through three steps once a Go client has reconnected to a Claude Managed Agents session and listed its history. First comes the lookup, which drops an event whose ID was seen before. Second, a fresh ID is recorded in the same set. Third, the event is dispatched by its concrete type, which the Go SDK exposes through `AsAny()` on the value from `stream.Current()`. A final `stream.Err()` check follows the loop.

```go
event := stream.Current()
if _, seen := seenEventIDs[event.ID]; seen {
    continue
}
seenEventIDs[event.ID] = struct{}{}
if msg, ok := event.AsAny().(anthropic.BetaManagedAgentsAgentMessageEvent); ok {
    for _, block := range msg.Content {
        fmt.Print(block.Text)
    }
}
```